Categorizing every request before handling it adds overhead, so the gain from specialized processing has to be larger than that cost. The application should also receive varied requests that call for different approaches, its developer should be able to define clear categories covering the use cases, and Claude should be able to do the classification reliably. A Claude API application that meets these four conditions is a good fit for a routing workflow.